**"Claude doesn't respond in channels that include guests"**

This Claude Tag reply appears in a Slack channel when two conditions hold together. First, one or more members of the channel are Slack guest accounts; a single guest is enough. Second, the guest setting covering that channel tells Claude not to respond around guests. An organization can see the message without ever having touched that setting, because the default produces it. The setting is **How should Claude work in channels with guests**, and the value responsible is **Restrict**.